Reading a colleague's differentiated economics plan, a department chair wants to tell which parts were pulled from a standards database and which rest on general knowledge of how the grades connect.

The note at the bottom of the teacher plan answers this. When the `k12-lesson-differentiation` skill, part of Anthropic's k12-teacher-skills repository, retrieves a Social Studies standard from the Learning Commons Knowledge Graph (KG), it has Claude add this footer:

*"Standard text retrieved from the Learning Commons KG. Prerequisite and forward standard grounding reflects [state] standards vertical alignment."*

Here `[state]` is a placeholder for the state concerned. The two sentences describe two origins. The standard's text comes from the Knowledge Graph. The prerequisite and forward standards come from knowledge of the state's vertical alignment, such as adjacent-grade standards in the same strand, because the tool `find_standards_progression_from_standard` returns no data for social studies standards.